Designers using a knitting pattern app can tell its assistant to change a stitch count, then say "put it back" if the result looks wrong. On Claude Haiku 3.5, the app served that second request through the model's `undo_edit` command.

Migrating to Claude Haiku 5.5 from Claude Haiku 3.5 or Claude Haiku 3 means moving the text editor tool, which lets the model edit files, to version `text_editor_20250728`. Two details of that version affect the app's Messages API code. The tool name is `str_replace_based_edit_tool`, so any handler that dispatches on the name has to match that string. And the version has no `undo_edit` command, so the branch that handled it can be removed. If "put it back" should keep working, the developer has to provide it another way, for instance by saving a copy of the pattern before each edit.